**Claude Code ran an `ant` command for me this morning inside its Bash sandbox, and afterwards I was signed out. What happened, and can I prevent it?**

Most likely your login was due for renewal. `ant auth login` gives Anthropic's `ant` CLI a short-lived token. With Claude Code's Bash sandbox on, a sandboxed call can't save a renewed token, and you may then have to sign in again.

To avoid a repeat, look at the `expires` time in `ant auth status`. Once it has passed, type this yourself at the Claude Code prompt before any sandboxed `ant` call:

```
! ant models list
```

The `!` prefix runs the command outside the sandbox, so the restriction on saving the renewed token doesn't apply to it.